**Key takeaway of "Find the limit"**

The "Find the limit" lesson in AI Fluency for Scientists (beta), a Claude Academy course, closes with one key takeaway: what AI can do keeps changing, and it keeps getting better. If an AI could not do something the last time a scientist tried, the lesson says to try the task again on the newest model.